A veterinary-practice software company wants appointment summaries to appear word by word on the receptionist's screen. The team has not yet picked a Claude model or a cloud, and worries that the live-typing effect will narrow both choices.

It does not. Message streaming, which delivers a Messages API response incrementally when the request sets `"stream": true`, works on every Claude model. The platform list is equally broad: the Claude API, Amazon Bedrock, Claude Platform on AWS, Claude Models on Google Cloud (Anthropic managed), Claude Models on Google Cloud (Google managed) and Microsoft Foundry all offer it.

The team can therefore choose its model and host on other grounds. One endpoint needs a closer look before committing: Amazon Bedrock's `bedrock-runtime` endpoint also streams for all models, but what it sends is not plain server-sent events.